A spy-novel co-writing app would rather pay for an extra attempt than show a writer a declined reply. Its founder sketches six backup models, some chosen purely for their prose style, and wonders whether the SDK will reject the list.

It won't. The fallback list of the client-side refusal fallback middleware, which is in beta, has no length limit and can name any model. All six can go in, and they are tried in order when a response has `stop_reason: "refusal"`.

The choice does affect cost. Claude Platform defines a set of permitted fallback models, and a model outside that set answers at the normal price, with no credit. The founder should check each of the six against the permitted fallback models before budgeting for retries.